At two in the morning, an on-call engineer for an online events company is paged because well-formed requests to Zoom have started failing on Zoom's side. She has to decide whether to retry, wait or check for an outage.

For Zoom REST API server errors, the 5XX statuses, the Zoom plugin's common-errors reference gives a separate action for each. The plugin is partner-built and lives in Anthropic's knowledge-work-plugins repository.

- `500 Internal Server Error` is a Zoom server error: retry with exponential backoff, lengthening the wait between attempts.
- `502 Bad Gateway` is a gateway error: retry after a delay.
- `503 Service Unavailable` means the Zoom service is down: check status.zoom.us and retry later.

All three involve a retry, but `503` is the one where the reference also names the status page. If her logs show `503`, she opens status.zoom.us before trying again.